`organization_ids[]` is an optional filter on `GET /v1/compliance/apps/sessions/remote`, the Compliance API endpoint that lists remote sessions (for example, Cowork in the cloud and Claude Tag) for Claude Enterprise organizations. It accepts up to 500 values and narrows the results to those organizations. With the parameter left off, the list uses its default organization-wide scope and includes every claude.ai organization that the calling key can read.